Turn-scoped messages are a variant of mid-conversation system messages in the Claude API, and they have their own beta header. The broader feature lets a developer append a system message in the middle of a conversation, but only on the models that accept it. The page `https://platform.claude.com/docs/en/build-with-claude/mid-conversation-system-messages.md` explains how to append one, which models accept it, the turn-scoped variant with its header, and the effect on the prompt cache.